**When the localhost redirect fails during MCP sign-in**

If the automatic localhost redirect doesn't work while a Claude Code user is authenticating to an MCP server with OAuth, the sign-in can still be finished. The user pastes the callback URL by hand, and authentication completes that way. Anthropic added this option, a manual URL paste fallback, in Claude Code 2.1.63.